At a real-estate listings company, one engineer is promoted to lead the description-writing project and a contractor is leaving it. The developer copies the code that added them, with the project's ID first, and finds the arguments don't line up.

In the Anthropic Python SDK, the Claude Platform Admin API methods that change or remove a workspace member order things differently from `members.add`, which takes the workspace ID positionally. A workspace is the unit that separates projects. Both `update` and `remove` take the user ID positionally and the workspace as the keyword `workspace_id`:

```python
import anthropic

client = anthropic.Anthropic()  # org:admin token in ANTHROPIC_AUTH_TOKEN

client.organization.workspaces.members.update(
    "user_01WxYzAbCdEfGhJkMnPqRsTu",
    workspace_id="wrkspc_01JwQvzr7rXLA5AGx3HKfFUJ",
    workspace_role="workspace_admin",
)

client.organization.workspaces.members.remove(
    "user_01WxYzAbCdEfGhJkMnPqRsTu",
    workspace_id="wrkspc_01JwQvzr7rXLA5AGx3HKfFUJ",
)
```

The developer substitutes the lead's ID in the first call and the contractor's in the second. `ANTHROPIC_API_KEY` should be unset so that the token is sent.